Setting `authorization_token` on a `github_repository` resource is what allows `git push` from a repository mounted in a Claude Managed Agents (beta) session. This holds for public repositories too. If the field is missing, a public repository still clones into the sandbox and the agent can still commit in its clone, yet the push fails. A Python resource entry for a public repository that the agent will push to looks like this:

```python
{
    "type": "github_repository",
    "url": "https://github.com/org/repo",
    "authorization_token": "ghp_your_github_token",
}
```